**Q: I found SEP-2596 on the MCP site. Can I treat it as the rulebook for how deprecation works today?**

Treat it as history. SEP-2596, "Specification Feature Lifecycle and Deprecation Policy", is a Model Context Protocol (MCP) SEP of type Process. Den Delimarsky (@localden) authored it, also served as its sponsor, and created it on 2026-04-17; the pull request is #2596.

Its status is Final, and it is preserved as a record of the design as it was accepted. Protocol changes made after finalization do not appear in it. When you need authoritative requirements, read the current MCP specification and its changelog, and use SEP-2596 to understand the accepted design and the reasoning behind it.